**Q: I asked only for spam transactions, yet my TRES Finance ledger link came back with an extra `showSpam` parameter. Why is it there?**

It comes from a validation rule in the tres-ledger-link skill, which belongs to the TRES Finance plugin for Claude Code. When the `activities` filter includes `SPAM`, the skill tells Claude to set `showSpam=true` as well, so that the link is self-contained. Here `activities` is the multi-select filter that holds uppercase tag IDs, and `showSpam` is a boolean filter.

The skill's example for Ethereum SPAM transactions shows both parameters together:

```
https://<subdomain>.tres.finance/ledger?fromDate=2026-04-01&toDate=2026-04-30&dateType=Custom%20date&platforms=ethereum&activities=SPAM&showSpam=true
```